Three credential errors in Claude Code, one per cloud provider, share a likely cause:

- `Could not load credentials from any providers` on Amazon Bedrock
- `Could not load the default credentials` on Google Cloud's Agent Platform
- `ChainedTokenCredential authentication failed` on Microsoft Foundry

They apply when you have configured Claude Code to use that cloud provider. In each case, the provider's command-line tool (CLI) is probably not authenticated in the shell you are currently using.